# Troubleshooting: the wrong skill or subagent runs in Claude Code

In Claude Code, a skill is a markdown file of instructions or knowledge, and a subagent is a worker with its own isolated context.

**Symptom: `/deploy` ignores the project's `deploy` skill.**
When two skills share a name, only one applies. Check first whether your organization deploys a `deploy` skill through managed settings, because that version is used over any saved personally or in the project. If there is no managed version, look for a personal skill with the same name. Claude Code uses your personal skill over the project's.

**Symptom: your personal subagent is not the one that runs.**
Subagents rank the other way. With no managed version, the project's subagent is used over your same-named personal one. A managed subagent is used over both.

**Question: does a plugin's skill hide your own skill of the same name?**
It does not. A plugin skill is prefixed with the plugin's name, so both it and your own skill remain usable.

**Symptom: skills trigger unreliably, or Claude loses track of conventions.**
The setup may be carrying too much. Each feature you add consumes context, and an excess can fill the context window or add noise that makes Claude less effective. One remedy is to remove skill descriptions that Claude doesn't need to see. For a skill you own, set the following in its frontmatter:

```yaml
disable-model-invocation: true
```

That line keeps the description out of Claude's context, and nothing from the skill loads until you invoke it yourself. When someone else wrote the skill, use `skillOverrides` in settings, which does the same without an edit to the skill's file.